Before an integration can read Security posture events from the Activity Feed of Anthropic's Compliance API, three things need to be in place. First, the Compliance API has to be enabled. Second, the integration needs a Compliance Access Key that covers the organization. Third, that key has to carry a suitable scope, and one of two is enough: `read:compliance_activities` or `read:org_audit`.